Windows PCs in third-party (3P) deployments of Claude Desktop switched to Microsoft OpenSSH 9.4 or newer for SSH hosts they had not connected to before, starting with v4.16336.0 on 2026-11-03. A PC that keeps no app data uses OpenSSH for all hosts. The release marked this as breaking. An organization can remain on the built-in library, with the side effect that Mac and Linux devices also use it, by setting `sshTransport` to `builtin` in every place where it manages settings.